**The final re-run reserve**

The reserve in a measured latency search is the part of the budget held back while speed changes to a Claude API workload are compared on an eval. It covers the final re-run, which is one fresh full pass over the eval's tasks, plus two rounds of removing each kept change once, the step that shows each change's share of the result. When money or time is short, the rest of the plan is cut before the reserve is.